**Does every Compliance API call authenticate with an API key?**

*I built our client on the assumption that one `x-api-key` header covers everything, and now flagged message reads return `Not found`.*

Some requests need a different credential. To read a flagged message through the Compliance API, send an access token for flagged messages in place of a key. If you already send that token and the read still returns 404, there are other possible causes to rule out.

The platform matters too. On Claude Models on Google Cloud (Anthropic managed) and on Claude Platform on AWS, you authenticate with the platform's credentials instead of a key.

When a bare 404 `Not found` appears in any of these three cases, check first that the request carries the credential that case calls for.